A team building a financial-report analyst tool has outgrown its small model and assumes that paying more buys a bigger window. They want to know what really separates the three larger current Claude models.

Size is not the differentiator. Claude Fable 5.2, Claude Opus 5.6 and Claude Sonnet 5.6 all have a 1M-token context window and 128K max output, and adaptive thinking, where the model decides how much to think, is always on for each.

Price, default effort and reliable knowledge cutoff are where they part. Claude Sonnet 5.6 costs $2 input / $10 output per million tokens, Claude Opus 5.6 costs $4 / $20, and both default to `medium` effort with an Oct 2026 cutoff. Claude Fable 5.2 costs $8 / $40, defaults to `high` effort, and has an earlier cutoff of Jun 2026.